Format, audience, key question and context are settled before any comps sheet, a peer comparison spreadsheet, gets built. Format means a preferred layout or an adapted template style. The audience might be an investment committee, a board presentation, a quick reference or a detailed memo. Valuation, growth analysis, competitive positioning or efficiency could be the key question, while the context may be an M&A evaluation, investment decision, sector benchmarking or performance review. Anthropic's comps-analysis skill, in anthropics/financial-services, directs Claude to raise these four points first.